A developer at a logistics company is asked to build a small tool that answers managers' questions about shipment graphs. His first idea is to copy every plotted number into a table by hand and paste that table into a prompt.

The Claude API offers a more direct route. The Claude Cookbook recipe "Working with charts, graphs, and slide decks", published March 3, 2024, says the best way to pass charts and graphs to Claude is through its vision capabilities and PDF support, the feature that lets a request carry a PDF document. He gives Claude a PDF of the graph together with a text question about it, both in one user message. In Python, with `base64_string` holding the base64-encoded PDF:

```python
messages = [{
    "role": "user",
    "content": [
        {"type": "document",
         "source": {"type": "base64", "media_type": "application/pdf", "data": base64_string}},
        {"type": "text", "text": "Which month had the most shipments?"},
    ],
}]
```